Cache read pricing under prompt caching falls into three tiers on Claude Platform, each a share of the model's own base input price:

- **2.5%:** Claude Fable 5.2, Claude Mythos 5.2, Claude Fable 5.1, and Claude Mythos 5.1
- **5%:** Claude Opus 5.6, Claude Opus 5.5, Claude Sonnet 5.6, and Claude Sonnet 5.5
- **10%:** other models, including Claude Opus 5

No one percentage or dollar figure covers every model.